Kwame is connecting an inventory dashboard to a Model Context Protocol (MCP) server. Each tool call returns a stream of several messages, and he has written a fragile parser that discards everything except the last one.

The server can do this for him. On the StreamableHTTP transport, the `json_response` argument of the Python `FastMCP` constructor disables streaming for POST request responses:

```python
mcp = FastMCP(json_response=True)
```

Instead of multiple SSE (server-sent events) messages arriving while the tool executes, the client receives only the final tool result as plain JSON. Kwame can delete his parser and read one response.

Turning streaming off has a cost. No intermediate progress messages are delivered, and no log statements arrive during execution. If anyone on his team watches those messages while slow tools run, they will stop seeing them once the flag is set.